**Can someone walk me through this line from a Claude Managed Agents TypeScript client? `await Promise.all([runTools(), followSession(stop.signal).finally(() => runner.abort())]);`**

It runs two tasks together. `runner` is the session tool runner from `client.beta.sessions.events.toolRunner`, and `runTools()` iterates it, reporting failed custom tool calls:

```typescript
async function runTools() {
  for await (const call of runner) if (call.isError) console.error(`${call.name} failed`);
}
```

`followSession` is your own event loop: it sends the `user.message`, follows the stream and passes the `AbortController` signal to its requests. The `.finally` stops the runner as soon as `followSession` returns. If it returns because a stream dropped, the runner is stopped mid-turn. It must therefore reconnect until it reads `session.status_terminated`, or `session.status_idle` with a `stop_reason.type` other than `requires_action`.